A subagent finishes its piece of a coding task some time after the lead agent, Claude Fable 5.1, launched it and moved on. The launch call returned immediately, so it could not carry the outcome. How does the lead learn what the subagent produced? Once the result is ready, the harness, which is the code running the agent loop, passes it back in a later `user` message. Every subagent's result travels to the lead this way.